**Summary body and reconciliation block compared**

A summary written under the `stakeholder-summary` skill in Anthropic's claude-for-legal commercial-legal plugin can contain two kinds of text that follow different rules. The body explains a reviewed contract to a business stakeholder. The escalation reconciliation block records how many of the approvers named in the review have been routed to.

| | Summary body | Reconciliation block |
|---|---|---|
| Nature | Narrative | Housekeeping |
| 200-word cap | Applies | Exempt |
| Shortest form | "this is fine, sign it," when that is the honest summary | One status line when all approvers are routed, or nothing when the review surfaced no escalations |

The body is governed by the skill's guidance on tone. According to the skill, stakeholders remember two things about legal: "did it block me, and did it make sense." Claude is therefore told to write as though explaining the contract to a smart colleague over coffee, and not as though drafting a memo to file. A clean review gets a short answer, and Claude is not to stretch it into three paragraphs to appear thorough.

The block follows a template instead of a voice. When all N named approvers have been routed, it reads:

```markdown
**Escalation status:** [N] of [N] escalation targets routed.
```

If the upstream review raised no escalations, the summary carries no block at all. The word-count exemption covers the block only, so length discipline on the body stays in force whether or not a block is present.